Tomás runs Claude Code in iTerm2 on his Mac and expects each parallel worker to get a pane in that window. He asks for a team to review a billing service, but the panes never show up there.

For Claude Code agent teams (experimental, enabled with `CLAUDE_CODE_EXPERIMENTAL_AGENT_TEAMS=1`), the fix is to select iTerm2's own panes explicitly. He sets `teammateMode` to `"iterm2"` in `~/.claude/settings.json` and restarts:

```json
{
  "teammateMode": "iterm2"
}
```

This value comes with a restriction. Teammates then start only when he runs Claude Code in iTerm2 with `it2` set up, so a session in another terminal won't start them. Setting up `it2` means installing the `it2` CLI and enabling the Python API in **iTerm2 > Settings > General > Magic > Enable Python API**.